**Meeting minutes: how far to rely on Anthropic's tau2-bench retail search**

*Topic.* Whether the first search run with `hillclimb`, the Claude API skill's configuration search command, supports lowering effort or changing model on the team's support agent.

*Item 1, setup.* The lead summarized the test: 114 retail tasks on the public harness against the Claude API, Claude Haiku 4.5 as simulated customer, Claude Sonnet 5 as judge. Cost per task includes agent and simulated-user tokens at list prices, without the judge. The agents were earlier models, Claude Opus 5 and Claude Sonnet 5.

*Item 2, the effort step.* The group found this step well supported. Claude Opus 5 at `low` passed 42 and 46 of 57 held-out tasks, a mean of 44.0 over a floor of 43. It cost $0.1187 against a $0.1208 gate, and it emitted 34% fewer output tokens with the number of calls flat. A later three-run confirm gave 77.8%, compared with 76.0% at default effort.

*Item 3, the final configuration.* One engineer flagged that the 61% saving came with a borderline score. Claude Sonnet 5 at `low` with one prompt edit reached 74.3% on three fresh runs, 1 task in 57 under the start. It stayed within the preset 2-point band by 0.14 of a task and was below the 43-of-57 floor.

*Item 4, cost drivers.* On that workload, turn count and the cached prefix re-read each turn set the cost per task, and prompt wording did not. Effort and model produced the savings, each confirmed by its mechanism in usage data.

*Decision.* Test effort and model on the team's own tasks and current models before changing production.